**Q: I'm a solo lawyer setting up the litigation-legal plugin from Anthropic's claude-for-legal repository. What will the setup interview ask about how I run my office?**

That comes in Section S3, "Office management and landscape," on the solo path of the `/cold-start-interview` skill. It covers seven topics: statute of limitations tracking, case management software, document storage, frequent fora (the courts you actually appear in), frequent adverse parties or counsel, your bench of co-counsel and referral attorneys, and conflicts clearance. The co-counsel question asks who you associate in for cases outside your comfort zone and who refers out to you. You may not hear all seven, because the skill tells Claude to skip any question whose answer is obvious from earlier context.